The longest tentative runway among active Claude Sonnet models reaches December 21, 2027, the "not sooner than" retirement date of `claude-sonnet-5-6`. The shortest reaches February 17, 2027 and belongs to `claude-sonnet-4-6`. Between them fall June 30, 2027, which goes with `claude-sonnet-5`, and September 28, 2027, which goes with `claude-sonnet-5-5`. These dates hold for Anthropic-operated platforms, the Claude API among them, while partner-operated platforms set schedules of their own.